**Connecting Win32 dialog panels to Zoom video**

Getting Zoom Video SDK video into a Win32 dialog means giving the SDK the HWNDs of the dialog's panel controls. The partner-built Zoom plugin's example prepares the SDK and device lists when the dialog receives `WM_INITDIALOG`. Later, when the start-video command arrives through `WM_COMMAND`, it calls the manager's `StartVideo()` and looks up the self and remote panels:

```cpp
g_pSDKManager->StartVideo();
HWND selfVideoHwnd = GetDlgItem(hDlg, IDC_SELF_VIDEO);
g_pSDKManager->StartVideoPreview(selfVideoHwnd);
HWND remoteVideoHwnd = GetDlgItem(hDlg, IDC_REMOTE_VIDEO);
g_pSDKManager->SubscribeRemoteVideo(remoteVideoHwnd, "");
```

All of this sits in the dialog procedure `MainDialogProc`.